Linnea contributes to an open-source mapping library through her own fork. Midway through a Claude Code cloud session that she started from Slack, she realizes she also needs the original project, which belongs to another GitHub account. She would rather not start over.

The Claude Code 2.1.282 changelog added this for cloud sessions: a repository from a different GitHub owner, such as a fork's upstream, can be attached to a running session that already has one. Sessions started from Slack are included, so Linnea attaches the upstream repository to the session in progress.

Her colleague Bram hosts his code elsewhere. For a cloud session whose repository is on a Git server other than GitHub, the 2.1.282 changelog added two links to the repository menu, "Open repository" and "Open compare page".